**Why can't my self-hosted Claude Managed Agents sandbox use a vault secret as an env var? Did I misconfigure something?**

Nothing is misconfigured: vault credentials of type `environment_variable` are not yet supported in `self_hosted` environments. The feature depends on where outbound traffic leaves. In a `cloud` environment, requests pass through Anthropic-managed egress, and the secret is substituted at that point. A self-hosted sandbox sends traffic through your own network, so Anthropic has no place to perform the substitution.

Two alternatives work for self-hosted sandboxes. One is MCP credentials. The other is a host-side custom tool, which is a custom tool that your own host executes.